Having enabled Anthropic's healthcare configuration in the company's original Anthropic organization, a telehealth startup is now moving its visit-summary feature to Google Cloud. The developer assumes the setting follows the company over.

It doesn't. Account setup for Claude Models on Google Cloud (Anthropic managed) creates a new Anthropic organization, and HIPAA readiness doesn't carry over from another organization. It has to be enabled for the new one.

Two properties deserve attention first. HIPAA readiness applies to the whole organization, so it covers more than the one feature being migrated. It is also permanent: once it is on, an administrator can't disable it. Before enabling it, the developer should check the feature eligibility table and the list of what HIPAA readiness does not cover. The HIPAA Implementation Guide at `https://trust.anthropic.com/resources` describes requirements, covered features and what to confirm with the Anthropic account representative.